# Three outcomes of one call: tracing client-side fallback in Python

The program below makes a single SDK call, yet that call can end in three ways. It uses client-side fallback, a beta feature for the Claude Messages API that is implemented as SDK middleware, meaning code that wraps every request. The middleware is configured once, when the client is built, and the application holds no retry logic.

```python
from anthropic import Anthropic, BetaRefusalFallbackMiddleware

client = Anthropic(
    middleware=[
        BetaRefusalFallbackMiddleware([{"model": "claude-opus-4-8"}]),
    ],
)

response = client.beta.messages.create(
    model="claude-opus-5-5",
    max_tokens=1024,
    messages=[{"role": "user", "content": "Explain how a stack canary works."}],
)
print("Served by", response.model)
```

**Outcome 1: the requested model answers.** No refusal occurred, so nothing is retried, and `response.model` names `claude-opus-5-5`.

**Outcome 2: the requested model refuses and the fallback answers.** The middleware takes the original request and sends it to the next entry in the list, here `claude-opus-4-8`. With a longer list it continues until a model answers or no entries remain. `response.model` now names the model that answered, and a `fallback` block marks the handover, as it does with server-side fallback. The retry is a separate request at the fallback model's prices. The middleware redeems fallback credit on your behalf, which keeps a cached conversation from being billed as a second cache write.

**Outcome 3: every model declines.** The call returns normally with the last refusal. It does not raise an error, so an exception handler won't see this case, and the application has to look for the refusal in the response.